An interactive fiction app streams each scene and saves the assistant's reply for the next turn. Sometimes one model stops mid-scene and another finishes it. The developer has been squashing such replies into a single string before resending them.

With server-side fallback on the Claude API (beta, header `server-side-fallback-2026-07-01`), a `fallback` content block marks each handover between models, and the reply should go back as blocks. Three things always stay. Every `fallback` block remains in the position where it appeared. All `text` blocks are kept, on either side of the handover. Everything after the last `fallback` block is kept too, whatever its type.

Editing matters only after a refusal partway through a stream, because that is when blocks precede the last `fallback` block. Some of those earlier blocks, such as `tool_use` and `thinking`, get dropped. In a non-streaming response, the `fallback` blocks come first.